`enableWeakerNestedSandbox` is a Linux mode of Anthropic Sandbox Runtime (srt) that allows the sandbox to work inside Docker environments without privileged namespaces. The Linux implementation provides strong filesystem and network isolation according to srt's README, but this option considerably weakens security. It should only be used in cases where additional isolation is otherwise enforced.